**Moving from Console work to a Claude Enterprise team**

**Q:** At my last job I replaced Console Admin API keys regularly. My new employer runs Claude Enterprise, and I assume Enterprise keys have their own, heavier process. What do I need to relearn?

**A:** The procedure is the one you already know. A single three-step sequence covers both kinds of Admin API key, Console and Enterprise:

1. Create a new key, following the creation steps for your kind of organization.
2. Switch your program to the new key and check that its calls succeed.
3. Delete the old key.

Deletion happens in a different place. Console Admin API keys are deleted on the **Admin keys** page in the Claude Console, while Enterprise Admin API keys are deleted on the API settings page in claude.ai.